Every month, the Owner of a grocery chain's Claude organization posts a message asking colleagues to reply if they have shared a sales dashboard made with Claude. Replies trickle in and the list is never complete.

The admin settings on Team and Enterprise plans already show this. Dashboards and data stories built from a data warehouse or connected apps with the Data template are Claude Data artifacts, and every shared one can be seen with its owner and visibility:

1. Go to Organization settings > Artifacts.
2. Find Published artifacts.
3. Filter Type to Data.

The filtered list covers shared Claude Data artifacts, so the Owner can tell who owns each shared dashboard and what its visibility is without polling anyone.